A small team behind a home-repair advice bot is changing how long chats get summarized so that Claude Fable 5.2 keeps its earlier reasoning on the Claude API. The change could alter answers, and they have no quality tests.

For behavior-affecting fixes under preserved thinking, the check that invalidates `thinking` blocks after edits to earlier turns, a minimal eval has three parts. The first is a frozen set of 20-30 real conversations taken from captured traffic. The second is whichever per-conversation judgment is cheapest for the workload: golden outputs to diff against, a short rubric, or an automated checker. For free-form repair advice, a short rubric may be the easy choice. The third is a runner that replays one configuration and reports the pass rate beside the break share, meaning the share of conversations in which reasoning broke.